**Retrospective: the approval request that nobody answered**

*What happened.* A teammate reproduced the steps of `/claude-api latency-optimize` by hand while profiling our Claude API summarizer. That subcommand of the `/claude-api` skill looks for ways to shorten the time per completed task. His reply listed the findings, asked for approval to run billed timing tests, and then made the `AskUserQuestion` call that collects restrictions. The service owner answered the multiple-choice questions, and the spending request above them got no response.

*Cause.* The order was wrong. In this workflow, an approval request printed ahead of the `AskUserQuestion` call never gets a reply. The request belongs after the answers, it is priced on those answers, and it ends the turn.

*What went right.* No money was spent. The default for any spend in `latency-optimize` is always "nothing billed", so an unanswered request authorizes nothing. The unbilled work also finished on time, because other open decisions are handled differently: a default is stated and work begins, and reading code, fetching pages and profiling never wait on an answer.

*Sequence to follow.*

1. Report the findings.
2. Ask about restrictions once, in a single `AskUserQuestion` call with at most four multiple-choice questions. They cover cost per task, allowed quality drop, the latency metric and the percentile. Keep the wording and options as written, and label the first option "(Default)".
3. Leave out questions that the request already answers or that the code settles beyond doubt.
4. After the answers arrive, ask for approval of the spend with its price, and end the turn there.

The restriction questions are not asked when the user wants documentation only or has gone away. A user who asked a question gets a full answer first and is asked about restrictions only once they want something measured or changed.